"NetSuite: from the export, per your profile" is the kind of line a person should see when a skill has used exports from a system their plant profile marks as `file`, meaning file-based. What they should not see is a remark that the system "needs authorising" or a set of connector setup steps, unless they have asked how to connect it. The instruction is part of the shared reply rules, `shared/replies.md`, that apply across the skills of the Claude for Manufacturing plugin.